**Which response field holds the agent versions?**

*Question:* New to this API. After I list the versions of my Claude agent on Bedrock, is the response a plain JSON array that I can loop over?

*Answer:* The top level is an object, and the array sits inside it. The beta List Agent Versions endpoint for Claude Managed Agents on Amazon Bedrock (`GET /anthropic/v1/agents/{agent_id}/versions`) returns the agent versions in a field named `data`. That field is an array of `BetaManagedAgentsBedrockAgentListItem` objects, so loop over `data` to read the versions. Next to `data`, the response can carry `next_page`, an opaque cursor for the next page that is null or omitted when there are no more results.